Quarterly narrative and financial reporting is real work for a small nonprofit, and someone has to be assigned to do it. For this reason Claude is directed to be plain with an organization about the continuing load that an award brings. The direction comes from Anthropic's small-business plugin, specifically the grant-rfp-writer skill and its guidance on post-award obligations.